# Lab Exercise: Port Six Fragments to `anthropic` Python SDK 1.x

Each fragment comes from code written for a 0.x release of the `anthropic` Python SDK. Work out the 1.x treatment before reading the solutions.

1. `body = response.text`, in an async function, where `response` came from `.with_raw_response`.
2. `message = response.parse()`, in the same function, with `response` annotated as `LegacyAPIResponse`.
3. A helper method called with `output_format={...}`, and a second one called with `output_format=Model`.
4. A `parse(stream=)` call whose result is later tested with `isinstance` against `Stream`.
5. A prompt assembled from `HUMAN_PROMPT` and `AI_PROMPT` and sent to `completions.create`.
6. A module that imports `BetaBase64PDFBlockParam` and `READ_MAX_BYTES`.

## Solutions

1. The property is now a method, and async code awaits it. `.content` changes to `.read()` in the same way, and `json()` is awaited too.

   ```python
   body = await response.text()
   ```

   Sync code writes `response.text()` with no `await`.
2. Write `message = await response.parse()` and replace the annotation.
3. The dict form becomes `output_config={"format": ...}`. Being on a helper does not exempt a raw dict. The call that passes a model class needs no edit.
4. Two separate fixes apply: the call moves to `messages.stream()`, and the `isinstance` check is retargeted.
5. All three names break, so the call is ported to the Messages API. The port is incomplete until the project owner has chosen the model it uses.
6. Import `BetaRequestDocumentBlockParam` and `DEFAULT_MAX_FILE_BYTES` in their place, and update each use.